Zero signatures found, says the parser at a pet-food subscription service, although the response plainly ends with one. Its pattern looks for lines that begin with a keyboard hyphen.

`GET /v1/compliance/transparency_log/checkpoint`, an endpoint of the beta Access Transparency transparency log in the Compliance API, returns the latest checkpoint as `text/plain` in the C2SP signed note format. The body lists the origin, the tree size in decimal and the base64 root hash, each on its own line. A blank line follows, then one signature line for each key that signed. Such a line starts with an em dash (U+2014), names the origin and ends with a base64 value. These values are illustrative:

```text
axt.anthropic.com/25f6429a-3293-49bf-afed-cb312911554b
1207
C6C4HzGRqDNlbu54LWCvpDX0NcB5DRTmLcjM4u5vWUI=

— axt.anthropic.com/25f6429a-3293-49bf-afed-cb312911554b q83vATBFAiEAvL8m…(base64)…
```

The parser should match U+2014 and accept more than one signature line.